A bookkeeper says she was pushed into resigning after refusing to do something she believed the law forbids. A junior lawyer at a small firm is asked to outline her state-law claim. The claim-chart skill in Anthropic's claude-for-legal repository has a template for wrongful termination in violation of public policy. It warns that the claim varies by state and uses California's *Tameny* formulation as representative.

The four baseline elements are an employer-employee relationship; termination or constructive discharge; violation of a fundamental public policy tethered to a statute or constitutional provision; and damages. Because she resigned, he examines constructive discharge under the second element. For the third, he must name the specific statute or constitutional provision behind the policy. The state-by-state variation means he checks his own state's pattern instruction or statute and edits the list before mapping any evidence.